**I thought Claude's token counter was an Opus and Sonnet feature. We use Haiku and are looking at Fable and Mythos. Are we out of luck?**

You're covered, because token counting on the Claude API supports all active models, including those three families. The Haiku models are `claude-haiku-5-5` and `claude-haiku-4-5-20251001`. Fable has `claude-fable-5-2`, `claude-fable-5-1` and `claude-fable-5`. On the Mythos side, the supported IDs are `claude-mythos-5-2`, `claude-mythos-5-1`, `claude-mythos-5` and `claude-mythos-preview`.

Pass the ID you want as `model` in a `messages/count_tokens` request to get the input token estimate for that model. If you compare results, note that Claude Mythos Preview and Claude 4.7 and later models use a newer tokenizer, which produces approximately 30 percent more tokens for the same text than earlier models.